While backfilling a database with an interior-design agent's past activity, a data engineer finds that the oldest rows have nothing in the column for which rule applied. Newer rows fill in fine, and she considers dropping the old ones.

They can be kept. Claude Managed Agents tool-use events that were recorded before the `evaluation` field existed lack that object, whose `type` names the permission policy behind the outcome. For those events the policy follows from `evaluated_permission`: read `"allow"` as `always_allow` and `"ask"` as `always_ask`. In Python, with each event as a dict:

```python
LEGACY = {"allow": "always_allow", "ask": "always_ask"}

def policy_for(event):
    if "evaluation" in event:
        return event["evaluation"]["type"]
    return LEGACY.get(event.get("evaluated_permission"))
```

The function returns `None` for a `"deny"` without `evaluation`. That shape appears when the agent names a tool that isn't enabled in the session, and no policy is evaluated.